A warehouse automation technician notices two annoyances with the Claude Code plugin that follows his conveyor monitoring service: the live link cuts out several times a shift, and some updates arrive in the wrong sequence or not at all. The link is a WebSocket MCP (Model Context Protocol) server.

The plugin-dev toolkit's server types reference, in anthropics/claude-plugins-official, treats these as two separate problems. For connection drops it advises implementing reconnection logic, checking network stability, verifying that the server supports WebSocket, and reviewing firewall settings. For message delivery it advises implementing message acknowledgment, handling out-of-order messages, and buffering during disconnection. He takes the cutouts to the first list, starting with the warehouse network and firewall, and passes the second list to the developer responsible for the message handling.